# Self-test: Claude Code background sessions in v2.1.203 and v2.1.206

Decide whether each statement is true or false. The topic is Claude Code's background sessions, dispatched from agent view (`claude agents`, research preview) and run by a supervisor that starts and restarts their processes.

**1. After v2.1.203, a gateway `ANTHROPIC_BASE_URL` exported in your shell reached every background session.**
False. It reached sessions dispatched from that shell into that same directory, and only when the supervisor shared that gateway environment. The fix ended a mismatch in which the URL was dropped but the accompanying API key was kept. The release also applied the dispatching shell's `PATH` to each session's worker.

**2. `CLAUDE_CODE_EXTRA_BODY` was fixed in the same release.**
False. This request-body override, when exported in the dispatching shell, was ignored by background sessions until v2.1.206.

**3. A failing `WorktreeCreate` hook could once stop a session from editing files outside a git repository.**
True. Version 2.1.203 ended that, so a hook failure outside a repository no longer blocked edits.

**4. In v2.1.203, opening a stopped session whose conversation was already open in another running session failed the row.**
False. That was the earlier behavior. Version 2.1.203 refused the open and showed a message.

**5. Both `Ctrl+X` and `claude rm` began clearing a deleted session from the supervisor's session list in v2.1.206.**
True. With the entry gone from that list, the row stopped coming back after a supervisor restart.